**Q: So I called `reset()` after an srt session on Windows and figured my project folder would be back to its old permissions. It undoes the write grant, doesn't it?**

It does not, and that is deliberate. On Windows (alpha), Anthropic Sandbox Runtime (srt) keeps the write grants on `allowWrite` roots, the paths in `filesystem.allowWrite`, from one session to the next. Granting a directory means writing an access entry that Windows copies to every file below it. The time this takes is proportional to the size of the tree, and taking the entry back costs as long again.

For that reason a root is granted the first time it is used. From then on, `initialize()` reads one access list per root, and `reset()` leaves the grant in place.